**Token costs of Claude API citations: questions and answers**

Citations let Claude point to the exact passages of a supplied document that support its response. These answers cover what the feature adds to token usage in the Messages API.

**Does enabling citations change input tokens?**
Yes, by a small amount. System prompt additions and the chunking of documents into citable units account for the increase.

**Do the quoted passages count as output?**
No. Internally the model writes citations in a standardized format, which is then parsed into location indices and cited text. The resulting `cited_text` field is a convenience and is excluded from output tokens.

**What happens in multi-turn conversations?**
When you pass `cited_text` back in subsequent turns, it is excluded from input tokens as well.

**What can be cached?**
The source documents can be. Citation blocks that Claude generates are not directly cacheable, so apply `cache_control` to the top-level document content blocks. Further requests with the same document then benefit from the cache.

**How is a block written for both features?**
In the Python SDK, the two fields share one document block, and a text block with the question comes after it in the message's `content` list. Here `long_document` is a string holding the text:

```python
content = [
    {
        "type": "document",
        "source": {"type": "text", "media_type": "text/plain", "data": long_document},
        "citations": {"enabled": True},
        "cache_control": {"type": "ephemeral"},
    },
    {"type": "text", "text": "What does this document say about API features?"},
]
```